# Questions about testing MCP Registry domain authentication before logging in

The official MCP Registry (in preview) offers two domain-based login methods through the `mcp-publisher` CLI: `login http` and `login dns`. Both rely on a published proof record of the form `v=MCPv1; k=...; p=...`.

**What does the Registry send for HTTP authentication?**
It sends a plain HTTPS `GET` to `https://<domain>/.well-known/mcp-registry-auth` with `User-Agent: mcp-registry/1.0` and `Accept: text/plain`. The timeout is 10 seconds for the whole request.

**Can I imitate that request?**
Yes. This command sets the same headers and prints the body followed by the status code. Run it from a network other than your own if you can.

```bash
curl -sS -o - -w '\n%{http_code}\n' \
  -H 'Accept: text/plain' \
  -A 'mcp-registry/1.0' \
  https://example.com/.well-known/mcp-registry-auth
```

**Which command checks DNS authentication?**
Run `dig TXT example.com +short` and look for an MCPv1 record. When none shows up, check the record name and value at your DNS provider, correct them, and allow for propagation and cached responses.

**Should the TXT record go under `_mcp-auth`?**
No. It must be published at exactly the domain given to `--domain`, not at a selector (a prefixed name) such as `_mcp-auth.<domain>`. If `dig TXT _mcp-auth.example.com +short` returns the proof record while `dig TXT example.com +short` does not, the name is wrong.

**Will the Registry tell me about a misplaced record?**
It will in one case. A well-formed MCPv1 record at `_mcp-auth.<domain>` or `_mcp-registry.<domain>`, with none at the requested domain, produces a specific error that identifies the misplaced record.